**Q: Anthropic's Enterprise AI Transformation Guide for Retail: the advice is foundation first, then pilots, then scale. Correct?**

Yes. Anthropic's Enterprise AI Transformation Guide for Retail sets out an approach in three parts, listed in that order. The first is to lay the foundation, which means stakeholder alignment and governance. The second is to launch strategic pilots, and the guide says these should be designed for quick, impactful wins. The third is to scale what works while building organizational capability, so a retailer grows its own capability at the same time as it expands the efforts that succeeded. Anthropic developed this structured approach working alongside retail leaders like Shopify, L'Oréal, and Lotte Homeshopping.